**Q: Surely `inference_geo` is part of the Claude request format and works wherever Claude is hosted?**

Its availability depends on the platform. The parameter, which selects where model inference runs on Claude 4.6 and later models, is available on three:

- the first-party Claude API
- Claude Platform on AWS
- Claude Models on Google Cloud (Anthropic managed)

It is not applicable on Amazon Bedrock or Claude Models on Google Cloud (Google managed), where the endpoint URL or inference profile determines the inference region. It is not applicable on Claude in Microsoft Foundry either, where deployments hosted on Azure can use the US Data Zone Standard deployment type to keep inference in the United States. The OpenAI SDK compatibility endpoint doesn't offer it. Watch the AWS naming: Claude Platform on AWS supports the parameter, and Amazon Bedrock does not.